In a tool-use loop with progress updates (Claude's notes between tool calls, display setting in beta on the Messages API), the assistant message in the next request is Claude's previous response in full, thinking blocks included. The user message carrying the `tool_result` follows it. In Python, where `previous_content` is the whole content of the earlier response:

```python
messages=[
    {"role": "user", "content": "Logins fail after an hour. Find out why."},
    {"role": "assistant", "content": previous_content},
    {"role": "user", "content": [{
        "type": "tool_result",
        "tool_use_id": tool_use_id,
        "content": "from session import retry  # tokens last 3600s",
    }]},
],
```